To find out which matter the employment-legal plugin in Anthropic's claude-for-legal repository is currently working on, there is one place to look, because the matter-workspace skill keeps no state file of its own. Running `/employment-legal:matter-workspace switch <slug>` changes that one place, and `/employment-legal:matter-workspace none` fills it with `none — practice-level context only`. The place is a single line in the practice-level CLAUDE.md: `Active matter:`, under the `## Matter workspaces` heading.